"Deploying Claude across financial services" is an article that Anthropic published on May 5, 2026. It introduces a practical deployment guide written for financial services firms. The guide goes through each Claude product, describes the pre-built finance agent reference architectures that Anthropic has shipped, gives customer examples, and lays out an adoption playbook in three phases. Anthropic frames it as an account of how firms are using Claude to compress their most time-consuming work.